**`/usage` and the Claude Code session defaults**

`/usage` is the command to run inside a Claude Code session when a task has cost more time, tokens, or interruptions than it should, and it shows where that cost went. The cause is usually one of four defaults. Interactive terminal and VS Code sessions start in auto mode. On most plans and providers, the session runs the default Claude Opus model at medium effort. The session decides whether to hand work to subagents, and it compacts the conversation as it grows. Until a task becomes too costly, these defaults are good enough to leave alone.